**Admin API `GET` requests and sign-out: independent of single sign-on setup**

`GET` requests to the user management endpoints of the Admin API work for a Claude Enterprise organization however single sign-on is configured. Signing a member out everywhere (in beta) is the other request with that property. This Python SDK lookup, for instance, runs the same under JIT, SCIM or advanced SSO:

```python
client = anthropic.Anthropic()

users = client.organization.users.list(email="departing@example.com")

for user in users:
    print(f"{user.id}: {user.email} ({user.role})")
```

Invite creation, role updates and member removals differ: they can return 400 when the identity provider controls that area.